**Handing a channel setting back to its inherited value**

To make a Slack channel stop overriding a Claude Tag setting, remove that setting from the channel's Terraform resource and apply. Terraform clears it, and an inherited value, such as the workspace's, takes effect. This works because a Claude Tag resource (beta, Claude Enterprise organizations only) declares everything about one channel or workspace, which also means an accidental omission clears a setting. One setting can't be cleared by omission: the channel's reply mode.